Mei runs a small plant nursery and is scripting a helper that sends a photo of a seedling to Claude along with a question. She has both pieces ready and hesitates over which to put first in the message, the picture or the words.

The Claude Cookbook image tutorial, published March 3, 2024, offers a pattern to copy for the Claude API. In both of its Python examples, the user message's `content` list opens with the image block, and a text block holding the instruction follows it. With `base64_string` as her JPEG encoded in base64 text, the list looks like this:

```python
content = [
    {
        "type": "image",
        "source": {"type": "base64", "media_type": "image/jpeg", "data": base64_string},
    },
    {"type": "text", "text": "Describe this image in two sentences."},
]
message_list = [{"role": "user", "content": content}]
```

Both blocks travel in a single user message, so Mei only needs to swap in her own question as the `text` value.